Did a member get the badge for a Claude Academy course, and on what date? For a Claude Enterprise organization using the Admin API, one field on the member's enrollment (their record in that course) answers both parts: `badge_issued_at`. Java code calls `badgeIssuedAt()`, PHP uses `badgeIssuedAt`, and C# and Go use `BadgeIssuedAt`. Don't use it as the completion check, which belongs to `status.type`: badges can be revoked or deleted, and some courses offer none.